**The `user.interrupt` procedure, step by step**

`user.interrupt` is the event an administrator uses to end unfinished turns after unpausing an agent on a self-hosted Claude Managed Agents server. Send it by itself to each session that hasn't ended, including sessions of unpaused coordinators that use the agent. Wait a few seconds, read the status, and list events with `order` set to `desc`. The interrupt closes open tool calls, yet the agent can then answer an earlier message and call tools. Repeat until the session is `idle` and either no `session.thread_status_running` event is newer than the last interrupt, or the newest `session.status_idle` event has `stop_reason.type` `budget_reached`.